The next-handler call in Anthropic SDK middleware forwards a request to the following middleware, or to the HTTP client from the last one. Each SDK language spells it in its own way:

| Language | Call |
|---|---|
| Python | `call_next(request)` |
| TypeScript | `next(request)` |
| C# | `next(request, cancellationToken)` |
| Go | `next(req)` |
| Java | `nextClient.execute(request, requestOptions)` |
| PHP | `$next($request)` |
| Ruby | `call_next.call(request)` |
| Rust | `next.run(request)` |